**Fast sanity tests for a Zoom Meeting SDK embed on Android?**

The Meeting SDK Android 5-Minute Preflight Runbook in the partner-built Zoom plugin for Claude (anthropics/knowledge-work-plugins) lists three quick probes, which are short checks run before deep debugging. The first is that init and auth succeed before any attempt to join or start a meeting. The second is that the join/start flow completes once on the target platform without stale state. The third covers the core media controls, namely audio, video and share, which should respond to the expected events.